Writing your own driver, for example with an automation library such as Playwright, is the advanced route to browser or computer use through Anthropic's Python and TypeScript SDKs. It is meant for cases where no existing driver fits. The shorter route is to begin with a driver that a partner has already published for the beta browser and computer toolsets. Those partners are E2B, Daytona, Browserbase, and Browser Use.